**Q: I set `omitClaudeMd: true` on my subagent, but it followed an instruction from a CLAUDE.md inside one of my subfolders. Did the setting fail?**

The setting is working as designed. In Claude Code, `omitClaudeMd: true` launches a subagent without the user, project, and local CLAUDE.md files. A subdirectory's `CLAUDE.md` still loads when the subagent works with files in that subdirectory, and so do matching path-scoped rules.

The built-in Explore and Plan agents behave the same way. They start without your CLAUDE.md files, but they pick up a subdirectory's `CLAUDE.md` and the matching path-scoped rules once they work with files there.